**Q: Charts are done. What do I hand off at the end of Task 4 in the initiating-coverage skill?**

A single zip file. The final step of Task 4 (Chart Generation) in the initiating-coverage skill, from anthropics/financial-services, packages all the chart files together with `chart_index.txt`. That index is a text file listing every chart with its description and category. The archive name follows this pattern:

```
[Company]_Charts_[Date].zip
```

The example given in the Task 4 instructions is `Tesla_Charts_2024-10-28.zip`. Inside sit all 25-35 chart files, including the four mandatory ones (chart_03, chart_04, chart_28 and chart_32), plus the index. Task 5 (Report Assembly) then extracts the charts from this zip.